Priya builds a research agent in Python that hands pieces of work to helper agents. She can't tell when each helper is done, so she has been guessing from gaps in the output.

The Claude Agent SDK offers a hook for this. A hook is a callback function that the SDK calls when an agent event happens, and the `SubagentStop` event lets her monitor when subagents finish their work. A typical use is logging a summary on completion:

```python
async def subagent_tracker(input_data, tool_use_id, context):
    print(f"[SUBAGENT] Completed: {input_data['agent_id']}")
    return {}

options = ClaudeAgentOptions(
    hooks={"SubagentStop": [HookMatcher(hooks=[subagent_tracker])]}
)
```

Each time a subagent completes, the callback prints a line with its ID, which tells Priya which helper finished.